A runnable example of Claude working inside Apple's Foundation Models framework ships alongside the Swift source that makes it possible. Developers who want to run that example, inspect the implementation of the beta package or look through reported issues find all three in one place. That place is the `ClaudeForFoundationModels` repository on GitHub (https://github.com/anthropics/ClaudeForFoundationModels), which hosts Claude for Foundation Models and its issue tracker.